Whether a teacher receives Claude Docs and Design pages or Word documents depends on one check: does the artifact tool offer Design among the published types it can create? A yes sends Claude to the instructions in `rendering/claude-artifact.md`. If Design is absent from the type list, or no tool of that kind exists, the instructions come from `rendering/docx.md` instead. This choice between two files is made in Step 5b of Anthropic's `k12-lesson-plan-creation` skill.